Priya manages build machines for a game studio. Claude Code sessions will run on those machines, and she would like the credentials they hold to be of little use if copied somewhere else.

The self-hosted Agent Proxy for Claude Code handles this by default. A self-hosted runner, the process that runs sessions on her infrastructure, registers through the proxy once it is given the proxy's address. The runner and its sessions then hold tokens that work only through an Agent Proxy for their environment. Priya needs to supply the address and avoid the settings that make a runner register directly with Anthropic.

The protection is not total. Some tokens on the runner also work without the proxy, including the secret the runner starts with and some of a session's tokens. She should keep the runner egress rule in place and limit runner privileges, secrets, and host access.